An engineer building a subtitle-generation tool got past a stubborn sign-in error by changing a flag. Organization management now works from his shell, but the same token won't let him send a test prompt to Claude.

That outcome follows from how `ant auth login` requests admin rights for the Claude Platform Admin API. The standard form uses `--admin`, which adds the `org:admin` scope to the scopes a sign-in already requests:

```bash
ant auth login --profile admin --admin
```

When that fails with `This organization doesn't allow signing in without an API key`, the fallback is to rerun the commands with `--scope "org:admin"` in place of `--admin`:

```bash
ant auth login --profile admin --scope "org:admin"
```

He used the second form. A token obtained this way can manage the organization but can't call Claude, so his test prompt needs a different credential.